# Timeline: tracing syncs through one session

Consider a Claude Managed Agents (beta) session in a self-hosted sandbox, served by an SDK worker (`EnvironmentWorker`) with default settings and one memory store attached. A sync writes changed memories from the store to disk and uploads files the agent changed. Times count from the worker's last sync.

| Time | Event | Worker action |
| --- | --- | --- |
| 6 s | A `write` to a memory file returns | The interval has not passed, so no sync runs |
| 15 s | No tool call occurs | Nothing happens |
| 22 s | A `read` of a file in the working directory returns | The interval has passed, so a sync runs |
| 25 s | An `edit` to a memory file returns | No sync runs |
| 27 s | The session goes idle | The changed file is uploaded immediately |
| 87 s | The session has been idle for 60 seconds | The final sync runs |

The 15-second row is empty because no timer drives syncing. The worker tests the interval after each call to a tool running in the sandbox, such as `bash`, `read` or a custom tool, whether or not that call involves memory.

At 27 seconds the SDK worker only uploads. It downloads nothing and deletes nothing, and without further tool calls nothing else syncs before the final sync. Another running session sees the change only once both sessions have synced, a wait with no fixed length.

The final sync is triggered by the session ending or by the idle limit, 60 seconds by default. It may last up to 60 seconds, and changes still not uploaded are lost. The worker then removes the directories it created.

`memory_sync_interval` (TypeScript: `memorySyncIntervalMs`; Go: `MemorySyncInterval`) changes the 15-second default, down to a minimum of 5 seconds. A shorter interval reduces staleness for other sessions and adds memory store requests.